**Exporting and clearing a finished campaign's work**

A developer at a marketing agency is building a wrap-up tool. When a campaign ends, the tool should copy the team's claude.ai conversations, uploads, and projects into the agency's archive and then remove them. Today an assistant does this by copying text by hand.

The Compliance API handles both steps with a Compliance Access Key, a key (`sk-ant-api01-...`) that a primary owner or organization owner creates on the API settings page in claude.ai. Two scopes, or key permissions, apply:

- `read:compliance_user_data` retrieves claude.ai chats, files, and projects.
- `delete:compliance_user_data` deletes them.

An export-only tool needs the read scope, and this tool needs both. A call beyond the key's scopes returns a 403 with a `Missing required scopes` message. A Console Admin API key isn't a substitute, since its Compliance API reach is limited to the Activity Feed and Safety Cases.